Picking an endpoint on Claude Platform starts with the kind of work involved. An application that sends a message to Claude for a conversational exchange is interacting with the model directly, and it calls the Messages API at `POST /v1/messages`. An application that needs a stateful agent running in a managed cloud sandbox uses Claude Managed Agents instead, through the Agents, Sessions, and Environments endpoints, all of which are in beta.